**I'd love for Claude to look at my calendar and prep me for meetings. Where in Slack should I ask for that?**

Ask in a one-to-one DM with Claude. In Claude Tag, the feature that brings Claude into Slack, that kind of DM runs on your own claude.ai account with your own connectors, and not on the organization's account. This makes it the right place for personal tasks. You could send:

```text
Pull my afternoon meetings from my calendar and draft a one-line prep note for each.
```

No @-mention is needed, since every message in the DM reaches Claude. A channel is a poorer fit for this request, because there an admin sets what Claude can reach and everyone in the channel sees the result.